The mathematics sequence of the `k12-lesson-plan-creation` skill runs its Learning Commons Knowledge Graph calls in three stages. First, Claude resolves the standard with `academicSubject="Mathematics"`. Second, it sends the prerequisite, learning-component, misconception and `find_curriculum_lessons` calls as one parallel batch, each with its full parameters. Third, it fetches materials. The ordering follows from the only two data dependencies between calls: the standard's `caseIdentifierUUID` and the `lessonIdentifier` that `find_curriculum_lessons` returns.